**Q: My .NET app throws `BadImageFormatException` with the Zoom Video SDK wrapper. That means my YUV-to-bitmap conversion produced a corrupt image, doesn't it?**

No. The UI Integration Guide for Zoom Video SDK Windows, in the partner-built Zoom plugin of Anthropic's knowledge-work-plugins repository, attributes `BadImageFormatException` to an x86/x64 mismatch. Match your Platform Target to the native SDK to fix it.

The guide lists two other runtime errors for C++/CLI wrappers. An `AccessViolationException` in a callback means the garbage collector moved the managed object, and the remedy is holding it through `gcroot<T^>` in the native handler. An `ObjectDisposedException` means the wrapper was used after Dispose, which the guide addresses by checking the wrapper's `m_disposed` flag.